Anthropic's November 12, 2026 guidance on choosing among Claude Haiku 5.5, Sonnet 5.5, Opus 5.5, and Fable 5.2 includes a rule for disappointing results that applies whichever model is selected. The first step is to try a higher effort setting before moving up a model. Moving up a model is the advised step when Claude had the context, clearly tried, and still got the task wrong.